**What to do once a Zoom token refresh succeeds**

Keeping the partner-built Zoom plugin connected after a successful OAuth refresh takes a few steps in the plugin's MCP (Model Context Protocol) setup guide. The user overwrites both saved tokens, access and refresh, and stops relying on the refresh token that was just used, since it counts as spent. If environment variables supply the tokens, a restart of Claude Code or a re-enable of the plugin follows an update to `ZOOM_MCP_ACCESS_TOKEN`.